**Q: Is there a simple pattern for catching an off-screen click from Claude before my automation performs it?**

Put a validation step between Claude's request and your executor. With the computer use tool your application runs every action, so it should confirm that each one is safe and valid first. This Python example bounds-checks a `left_click`:

```python
display_width, display_height = 1024, 768


def validate_action(action_type, params):
    if action_type == "left_click" and "coordinate" in params:
        x, y = params["coordinate"]
        if not (0 <= x < display_width and 0 <= y < display_height):
            return False, "Coordinates out of bounds"
    return True, None
```

The function returns a pair: `False` with a reason for a coordinate outside the display, and `True, None` otherwise. The upper bounds are exclusive, so on this 1024x768 display an `x` of 1024 fails. It covers only `left_click`; any other action type passes through unchecked.